**Seeing every batch in a Workspace with the Claude API**

When a developer needs an overview of all the batches of Message creation requests in a Workspace, the Claude API supplies it through a `GET` request to `/v1/messages/batches`. Whichever batches were created most recently appear at the start of the response, so a newly created batch comes ahead of older ones. This operation is called List Message Batches.

```
GET /v1/messages/batches
```